Subtitles that a C# video tool shortens with Claude occasionally come back with the wrong line breaks. Its developer already collects traces from the Anthropic C# SDK and has been saving text to temporary files to study the bad cases.

Recording content in the OpenTelemetry traces is a setting on the client. It sits three levels deep: `OpenTelemetry`, then `Traces`, then `ContentMode`.

```csharp
using Anthropic;
using Anthropic.Core;   // OpenTelemetryContentMode

AnthropicClient client = new()
{
    OpenTelemetry = new() { Traces = new() { ContentMode = OpenTelemetryContentMode.Content } },
};
```

The value `OpenTelemetryContentMode.Content` tells the client to record content, and its type needs the `using Anthropic.Core;` directive. The spans (records of single operations) go to a tracer provider that adds `com.anthropic.sdk.csharp*` with `AddSource`, and that provider must be registered before the first call that should be traced.